**Extracting the answer text from a Managed Agents session**

To turn a finished Claude Managed Agents session into one reply string, filter its event list down to the agent's messages and concatenate the text of their content blocks. A triage agent told to answer in JSON can then be parsed with `json.loads`. The events to keep are those whose `type` is `agent.message`.

```python
try:
    agent_events = [e for e in events if e.type == "agent.message"]
    verdict = json.loads("".join(b.text for e in agent_events for b in e.content))
finally:
    client.beta.sessions.archive(session.id)
```

In this Python SDK example, `events` is `client.beta.sessions.events.list(session.id).data`, and the `finally` block archives the session.